# How to test Zoom REST API credentials with three curl commands

These steps come from the REST API preflight runbook in the partner-built Zoom plugin, found in Anthropic's knowledge-work-plugins repository.

**Step 1. Settle the OAuth flow.** The runbook lists S2S (server-to-server), User, PKCE and Device flows, and says to pick the one matching the use case. The token URL is `https://zoom.us/oauth/token`. A wrong flow or token endpoint causes auth to fail immediately.

**Step 2. Request a token.** For S2S, POST to the token URL. The client ID and secret are joined by a colon, base64-encoded and sent as Basic authorization, and the form-encoded body carries the `account_credentials` grant type and the account ID.

```bash
curl -X POST "https://zoom.us/oauth/token" \
  -H "Authorization: Basic $(printf '%s:%s' "$ZOOM_CLIENT_ID" "$ZOOM_CLIENT_SECRET" | base64)" \
  -H "Content-Type: application/x-www-form-urlencoded" \
  -d "grant_type=account_credentials&account_id=$ZOOM_ACCOUNT_ID"
```

**Step 3. Check account context.** Send the token as a bearer credential to confirm that it can access the account context.

```bash
curl -X GET "https://api.zoom.us/v2/users/me" \
  -H "Authorization: Bearer $ZOOM_ACCESS_TOKEN"
```

**Step 4. Check the schema.** Listing the current user's meetings gives a quick sanity test of the response shape.

```bash
curl -X GET "https://api.zoom.us/v2/users/me/meetings?page_size=30" \
  -H "Authorization: Bearer $ZOOM_ACCESS_TOKEN"
```

**Step 5. Read the results.** The runbook expects JSON with HTTP 200, or clear JSON error codes. HTML error pages are not an expected result.

**Step 6. Review scopes.** Verify that the token contains the scopes the integration requires. Where operations are at admin or account level, check the app's and the account's permissions too. After any scope change, re-authorize.